**Is enabling a skill on claude.ai the only way to get it into a Claude Code cloud session? I figured a plugin turned on in my user settings would carry over too.**

There is a second way, but that plugin isn't it. Plugins enabled only in your user settings don't load in cloud sessions. The alternative to enabling the skill for your claude.ai account is committing it to the repository:

```text
.claude/skills/<skill-name>/SKILL.md
```

Cloud sessions in that repository can then load the skill. If you work with cloud threads in a project, check which of those threads load the repository's skills before relying on it. For Cowork sessions, enable the skill for your claude.ai account.